**Q: My manager asked for a short summary of MCP tunnels on Claude Platform: are they generally available, and who's responsible for security?**

They are not generally available. MCP tunnels on Claude Platform are a research preview, and trying them requires an access request at https://claude.com/form/mcp-tunnels.

Security comes partly from the design and partly from your team. The architecture supplies three strong defaults: outbound-only connectivity, end-to-end encryption and IP validation. The overall security of the tunnel stack still depends on how you configure and run it. Your share includes requiring OAuth on MCP servers, restricting `upstream.allowed_ips`, rotating credentials and monitoring logs.